**Calling Claude Opus 5.6 on Amazon Bedrock from Rust**

Claude Opus 5.6 is available on Amazon Bedrock through `bedrock-runtime` only, and this decides which client a Rust developer picks. A client from `anthropic::platforms::bedrock_mantle` is the wrong one here. For Claude Opus 5.6, and for any other model limited to `bedrock-runtime`, the Claude API Rust SDK (the `anthropic` crate) requires the client in the `anthropic::platforms::bedrock` module.